**Q: Zoom Probe SDK outputs: what comes back, and what do I do with it?**

Two things come back: a stream of diagnostic stats and a final report. In the architecture model from the probe-sdk skill of the Zoom plugin for Claude, which is partner-built and kept in the anthropics/knowledge-work-plugins repository, both outputs feed a UI gating decision. That is the point where the app's interface settles what happens before real-time media starts. The decision has three possible outcomes: allow join, warn, or block. A typical final report contains the network diagnostic result, basic info entries and supported feature entries. The skill advises each product to define its own explicit thresholds for mapping network, audio and video outcomes to those three results.